**Worked example: three requests to Plus AI MCP**

The Claude marketplace listing for Plus AI MCP, a plugin for making and editing PowerPoint presentations with Plus AI from Claude, offers three example requests. Each one lines up with capabilities that the listing names.

**Request 1: "Use my PowerPoint template to create a presentation on the history of ChatGPT."**
The user names a topic and points to a template of their own. Plus AI MCP accepts uploads of custom PowerPoint templates and design references, and it can use example slides too. The presentation it creates is a native PowerPoint file in PPTX format.

**Request 2: "Give me three design-forward versions of slide 3."**
Here the target is a single slide, and the user wants three alternatives. Editing slide content and layouts in existing presentations is among the plugin's capabilities, as is generating charts, tables, diagrams and icons.

**Request 3: "Update this sales deck based on my call notes with ACME Corp."**
This request pairs an existing deck with a set of notes. Notes are one of the inputs the plugin works from, alongside documents and source material, all of which it can turn into decks. It can also apply updates to a presentation using the user's templates.

**Afterward.** Whichever request produced the deck, Plus AI MCP offers two export formats: an editable PowerPoint file and a PDF file.